Label leakage in an eval means that the expected answer, or a near-paraphrase of it, appears somewhere the model can see. Places to check are the prompt, few-shot examples, the system message, tool descriptions and any file the agent can read. Leakage is common in few-shot setups assembled by copy-pasting from the golden set, the collection of cases with their reference answers.